Twelve characters is the limit for the short label on a question that a Claude Code slash command puts to its user; that label goes in `header`. Beside it sit the full wording in `question`, a true-or-false `multiSelect` flag, and an `options` list pairing each `label` with a `description`. Such objects go into the `questions` array, the parameter of the AskUserQuestion tool documented in Anthropic's plugin-dev command-development skill.

```typescript
{
  questions: [
    {
      question: "Which authentication method should we use?",
      header: "Auth method",
      multiSelect: false,
      options: [
        { label: "JWT", description: "Stateless, good for APIs" },
        { label: "Session", description: "Traditional, server-side state" }
      ]
    }
  ]
}
```